Before each job, a subtitle-checking service runs a home-made dry run so that a mistyped file ID or a moved repository does not wreck the work halfway through.

Claude Managed Agents already catches those two problems early. Files and GitHub repositories attached to a session are resources, and they are resolved during session creation. In TypeScript:

```ts
const session = await client.beta.sessions.create({
  agent: agent.id,
  environment_id: envId,
  resources: [
    { type: "file", file_id: file.id, mount_path: "/data.csv" }
  ],
});
```

A bad `file_id` or an unreachable repository surfaces on this call rather than mid-run, so the error handling belongs around it. A successful create shows that the resources resolved, and no more than that about progress: creation does not by itself start work or provision the sandbox, the container where tools run.